**Q: I've spent two days trying to restructure our background summarizer so Claude keeps its thinking. No betas allowed on this project. What trick am I missing?**

None. On Claude API models with preserved thinking, such as Claude Sonnet 5.5, thinking stays valid only while the history before it is unchanged. Background compaction, and keep-tail compaction (a summary plus the latest turns verbatim), have no natural append-only form without the `compact-2026-09-04` beta for on-demand compaction. The work is therefore a decision instead of a code fix. Measure what the shape costs in lost reasoning, then set `prefix_mismatch_behavior` explicitly. `"drop_block"` keeps serving, and `"error"` doesn't belong in production while this measured cause remains. If the beta becomes an option, check its model and platform availability first.